Reading a long diff in the detail view of Claude Code's earlier diff viewer (`/diff` outside fullscreen rendering, `cc-plugin-diff` mod disabled) works like a pager. Space advances a full viewport (`scroll:fullPageDown`), and Shift+Space or B goes back one (`scroll:fullPageUp`). PageDown and PageUp cover half a viewport (`scroll:pageDown`, `scroll:pageUp`). G or Home reaches the top (`scroll:top`); Shift+G or End reaches the bottom (`scroll:bottom`). The keys take effect only in the detail view and don't alter the `Scroll` context's defaults, because they are defined in `DiffDialog`.